**Anthropic's official plugin marketplace is built into Claude Code, isn't it? My provisioning script installs from it on brand-new machines.**

It isn't there from the start. Claude Code adds the official marketplace the first time someone starts an interactive terminal session, so on a machine where no one has opened an interactive session yet, it isn't registered. A script that installs from it needs to add the marketplace before the install:

```bash
claude plugin marketplace add anthropics/claude-plugins-official
claude plugin install commit-commands@claude-plugins-official
```

The first line registers the marketplace from its GitHub repository. The second installs a plugin from it, in this example `commit-commands`.